The Zoom plugin's Windows Meeting SDK architecture guide, in Anthropic's knowledge-work-plugins repository, describes a 3-step pattern that it says every Zoom Windows Meeting SDK feature follows. Step 1 is to get the feature's controller or helper, which the guide labels the singleton pattern. Step 2 is to implement the feature's event listener interface, labeled the observer pattern. Step 3 is to register that listener with the controller and then call the controller's methods.